**Fetching a spend limit is only a read, so I figured errors about "writes" can't happen there. Which failures should my Claude API code expect?**

An error with "writes" in its name is in fact possible on this read. The Get Spend Limit endpoint (`GET /v1/organizations/spend_limits/{spend_limit_id}`, in the beta organization API) can return the error code `spend_limits_admin_api_writes_not_enabled` with HTTP status 403, even though the method is GET.

That is the one code listed specifically for this endpoint, and it appears in the response body as the value of `error.details.error_code`. Your handling should also cover the Claude API's general HTTP errors, because any method, this one included, can return those too.